A new hire named Callum was told that the sales playbook is "already in Claude," yet the list he is looking at shows only the single workspace that he made himself yesterday. He is about to ask a teammate to send it again.

The Projects page in Claude, at claude.ai/projects, is split into three tabs: "Your projects," "Organization," and "Shared with you." The "Your projects" tab lists only projects that the user created, which explains what Callum sees. "Organization" lists projects that other members have shared with the organization.

When a project seems to be missing, the fix is to check all three tabs. Callum opens "Organization" first and then "Shared with you." His company is on a Team plan, one of the two plans, with Enterprise, on which projects can be shared.